**Runbook: an AWS KMS key fails to add on claude.ai**

Use this runbook when a Claude Enterprise administrator adds a customer-managed encryption key (CMEK) held in AWS KMS and claude.ai responds:

```text
The encryption key couldn’t be added.
```

**1. Interpret the message.** It reports a failed check on the key. **Add** on claude.ai runs the same check as **Verify** in the Claude Console, so look among the verification failure causes for the key's provider. Google Cloud KMS and Azure Key Vault have their own causes, and the steps below are for AWS KMS.

**2. Print the key policy.**

```bash
aws kms get-key-policy \
  --region <REGION> \
  --key-id <KEY_ARN> \
  --policy-name default
```

Confirm that the `org_uuid` condition lists the Anthropic organization ID without the `org_` prefix, that any `compartment_uuid` condition lists the compartment ID of each workspace the key is attached to, and that Anthropic's role gets access in the key policy itself rather than through IAM.

**3. Set aside expected CloudTrail entries.** Anthropic's key checks, which run when a key is verified, attached, or viewed on claude.ai, add four expected access-denied errors apiece. Exclude an entry only when every line here matches:

```text
userIdentity.accountId = 915198916910
resources.ARN = arn:aws:kms:<REGION>:<AWS_ACCOUNT_ID>:key/<KEY_ID>
requestParameters.encryptionContext.associatedData = Y21lay12YWxpZGF0aW9u
```

Never exclude on the `associatedData` line by itself, since any caller is able to supply that value.

**4. Try again.** After fixing the cause, click **Add key** once more. The details from the failed attempt are already in the dialog box. Select the checkbox, then click **Continue** and **Add** in that order.